Is thinking billed differently once a Claude request carries a fixed budget? It is not. Billing follows the general behavior of thinking on Claude Platform, and so do the thinking blocks in the response, their summaries and their signatures. A developer who knows how those work for thinking in general has nothing separate to learn for a Messages API request that sets `budget_tokens`, the deprecated mode known as extended thinking.